Cache read pricing in Claude prompt caching falls into three tiers, each a percentage of the model's base input price. The 2.5% tier covers Claude Fable 5.2, Claude Mythos 5.2, Claude Fable 5.1 and Claude Mythos 5.1. The 5% tier covers Claude Opus 5.6, Claude Opus 5.5, Claude Sonnet 5.6 and Claude Sonnet 5.5. Other models are charged 10%, and Claude Mythos 5 is one of them, at $1 per million tokens.